**Q: My AWS signing is set up for Claude Platform on AWS. Beyond the credentials, which headers should my Messages API call carry?**

The Claude Platform on AWS example for the beta Create a Message endpoint sends three headers in addition to its SigV4 authentication:

```bash
-H 'Content-Type: application/json' \
-H 'anthropic-version: 2026-10-21' \
-H "anthropic-workspace-id: $ANTHROPIC_AWS_WORKSPACE_ID" \
```

`Content-Type` marks the body as JSON, and `anthropic-version` carries the API version, `2026-10-21`. The third header, `anthropic-workspace-id`, holds the workspace ID, which the example reads from the environment variable `$ANTHROPIC_AWS_WORKSPACE_ID`. If you are adapting the direct Claude API example, add that header, because the direct example sends the first two but has no `anthropic-workspace-id` line.